**Converting settings.json hooks to the plugin format**

*My hooks are defined in `.claude/settings.json`. I assume Claude Code plugins use a different hook schema, so is there a converter, or do I translate by hand?*

There's nothing to translate, because the format is identical. A Claude Code plugin keeps its hooks in `hooks/hooks.json` under the plugin root. From the project root, create the directory:

```bash
mkdir -p my-plugin/hooks
```

Next, create `my-plugin/hooks/hooks.json` and copy the `hooks` object from your settings file into it. The same procedure covers hooks in `.claude/settings.local.json`.

One side effect to expect: as long as a hook exists in both the settings file and the plugin's `hooks/hooks.json`, it runs twice every time its event fires.